On-demand compaction (beta `compact-2026-09-04`) has an append-only form in which thinking blocks in the kept turns stay valid under preserved thinking. That form is offered on five platforms: the Claude API, Claude Platform on AWS, Google Cloud Vertex AI, Microsoft Foundry and Claude in Amazon Bedrock (`bedrock-mantle`). Which models support it varies from one platform to another.